Three days into planning a trade conference, the scheduling agent asks the Claude API for a summary and gets a 200 with empty `content`. The developer wants a different reaction for each cause.

With on-demand compaction (beta `compact-2026-09-04`, `"compaction": {"type": "summarize"}`), a response without a `compaction` block reports the summarization call's own `stop_reason`:

| `stop_reason` | Meaning |
|---|---|
| `max_tokens` | The summary was cut off |
| `model_context_window_exceeded` | There was no room for the summarization prompt |
| `refusal` | The call ended in a refusal |
| `tool_use` | The call ended in tool use |
| `end_turn` | No text was produced |

The reason suggests the next move. A cut-off summary calls for resending with more room. A prompt that did not fit calls for fewer messages, still exactly those of a request already sent. Continuing without a summary is also allowed.